`servers`, in `config/tunnel-client.yaml`, is the extra place where a Docker Compose install of a Claude Enterprise MCP tunnel must list a connector URL's subdomain. On any install type, that subdomain also has to match a route, and this holds for each install of the tunnel. A request for an unknown name doesn't reach the proxy, the `mcp-proxy` part of the tunnel stack. Fix a mismatch by correcting the connector URL or by adding the route. On a research preview tunnel, this guidance requires release 3.0.0 or later.